**Holding a scheduled job to one agent version**

A scheduled job that should keep using version 4 of an agent needs the object form below, because a bare string ID like `"agent_abc123"` means the latest version. A third option, `{type: "agent_with_overrides", id, version?, ...}`, adjusts agent settings locally. In the Claude Managed Agents beta, these choices are the same for CreateDeployment and CreateSession, and they all go in the required `agent` field.

```json
"agent": { "type": "agent", "id": "agent_abc123", "version": 4 }
```